# Briefing: fixed choices in the beta organization Analytics API

Several types in the Claude API's beta organization Analytics reference allow only a short, fixed set of options. This briefing covers four of them, for developers who write code that branches on these values.

**Who the usage belongs to.** `BetaAnalyticsActorType` states the kind of identity a row's usage is attributed to. It has four values:

```
BetaAnalyticsActorType = "api_actor" or "federated_actor" or "service_account_actor" or "user_actor"
```

**The actor itself.** `BetaAnalyticsActor` is a union, meaning that a value is one of several types. Its options are type names rather than strings, and there are four:

```
BetaAnalyticsActor = BetaAnalyticsReportUserActor or BetaAnalyticsServiceAccountActor or BetaAnalyticsFederatedActor or BetaAnalyticsAPIActor
```

**Claude Tag categories.** Five strings make up `BetaAnalyticsClaudeTagCategory`: `"dm"`, `"engaged"`, `"monitoring"`, `"proactive"` and `"scheduled"`. The reference's one-line signature shows the first three followed by "2 more", so the last two are easy to miss when skimming.

**Connector grouping.** `BetaAnalyticsConnectorGroupBy` names a dimension to group connector activity by. It offers three options, and artifact activity can be grouped by the same three:

```
BetaAnalyticsConnectorGroupBy = "product" or "rbac_group_id" or "user_id"
```

Counted together, that is four actor type strings, four actor union members, five Claude Tag categories and three connector grouping dimensions.